Changing the `model` value in a Claude API request can affect more than the model when the request also has Claude run code in its sandbox. Compatibility between older tool versions and newer models is not promised, so version support and API support both need review at that point. The preference is for the most recent code execution tool version that the integration can handle. Among the current three, the most recent is `code_execution_20260521`.